A preview on CloudFront is the last step of a build: a deploy preview workflow builds the application and deploys it there, after completion has been marked with the `agent-complete` label. Until then, the agent's progress can be followed through the commits pushed to a branch named `agent-runtime`. This sequence closes the pipeline of the Long-Horizon Coding Agent Demo, which is archived at anthropics/riv2025-long-horizon-coding-agent-demo.